**Questions and Answers: People, Data and Post-Mortems in AI Pilots**

*These answers reflect Anthropic's Enterprise AI Transformation Guide.*

**Why do some employees hold back from an AI pilot?**
The guide traces resistance and adoption gaps to team members who feel threatened by AI or who find new workflows disruptive. Its remedies are early involvement in designing the pilot, hands-on training aimed at confidence rather than a mere explanation of features, and celebration of early adopters who become internal advocates. A better way of using the technology, once a team member finds it, should be amplified across the organization.

**Should a pilot stop if the data turns out to be unsuitable?**
Anthropic advises pragmatic workarounds instead of a pause. Data quality and availability issues often surface mid-pilot, when teams learn that their existing data isn't structured for AI applications. A team can begin with better-quality subsets while improving broader data practices at the same time, or it can use AI to help clean and structure the problematic data itself.

**Are metrics enough for the review afterward?**
A post-mortem starts by examining the numbers but goes past surface metrics to understand what unfolded and why. The guide calls "anecdotal" proof points often more informative, such as unexpected benefits that users discovered, friction points met in practice, and workarounds invented where the technology didn't quite fit a workflow.

**What else should the post-mortem cover?**
Technical questions include system reliability, integration snags, data quality surprises, and infrastructure needs that only real-world conditions exposed. Understanding adoption, the guide says, "requires detective work": reviewers ask why some teams embraced the technology while others quietly resisted, and what practical barriers emerged.